**Why everyone with a seat gets an invitation**

A policy line telling staff to "use our account, not personal ones" is empty for anyone who has no invitation to the organization's Claude account. An admin on a Team or Enterprise plan therefore invites as many staff as there are seats, going beyond the people who requested access. Sending an invitation occupies a seat immediately, before it is accepted, so the count comes first. It appears as Total seats under Organization settings > Organization and access.